During code review at a podcast network on Claude Enterprise, a reviewer spots a Python lookup that turns the level behind each producer's Claude cap into a friendly label and raises an exception for anything it has not seen. The author argues that only four levels exist.

The Spend Limits API names four: `user` (a per-user override), `seat_tier`, `rbac_group` and `organization`. Scope types are meant to be treated as an open set, though, so code should fall through on an unknown value and keep running. A lookup with a default branch does that:

```python
LABELS = {
    "user": "Personal override",
    "seat_tier": "Seat tier",
    "rbac_group": "Group",
    "organization": "Company default",
}

def label(scope_type):
    return LABELS.get(scope_type, "Other")
```

A row from `GET /v1/organizations/spend_limits/effective` with an unfamiliar level is then shown as "Other", and the remaining producers are still processed.